To pick an action on a matter workspace in Anthropic's commercial-legal plugin (claude-for-legal repository), a user puts one of five words first: `new`, `list`, `switch`, `close` or `none`. A slug identifying the matter may follow. For example:

```
/commercial-legal:matter-workspace switch zenith-renewal
```

Here `switch` is the first token of `$ARGUMENTS`, the token on which dispatch happens. This pattern, written `<new | list | switch | close | none> [slug]`, belongs to the `matter-workspace` skill.